# Handoff note: splitting CMEK setup between an Azure admin and a Claude admin

A customer-managed encryption key (CMEK) held in Azure Key Vault involves two sides: the key is prepared in Azure and then added in Claude Platform or Claude Enterprise. When different people own the two sides, the work divides as follows.

**Azure side.** The Azure administrator creates the service principal for Anthropic's application, `anthropic-cmek-client-us`, and copies the `id` field from the output:

```bash
az ad sp create --id 8635ae1a-3e5d-44e8-a4ed-e0f614466f87
```

Once the key exists, that `id` goes in place of `<sp-object-id>` in a role assignment. The scope path ends in `/keys/<your-key-name>`, so the role covers one key and not the entire vault:

```bash
VAULT_ID=$(az keyvault show --name <your-vault-name> --query id -o tsv)

az role assignment create \
  --role "Key Vault Crypto Service Encryption User" \
  --assignee-object-id <sp-object-id> \
  --assignee-principal-type ServicePrincipal \
  --scope "${VAULT_ID}/keys/<your-key-name>"
```

Both commands are needed whether the key is new or already in the vault. Tagging an existing key for the Anthropic organization stands in for key creation and nothing else.

**What crosses over.** Three values travel from Azure to the person working in Claude: the vault URI, the key name, and the tenant ID.

**Claude side.** The key details dialog works the same way on Claude Platform and Claude Enterprise. It displays an **Organization tag**, which the administrator confirms is present on the key. The three values go into **Vault URI**, **Key name**, and **Tenant ID**. **Client ID** stays blank, and **Add** submits the form. On Claude Enterprise, adding the key is permanent.

A Claude Platform team has a second route: adding and attaching the key can be scripted with the Admin API in place of the Claude Console.